Every dollar of fees owed for Claude on a Marketplace Platform, such as Claude in Microsoft Foundry or Claude Platform on AWS, is invoiced as 100 units worth one cent each. The dollar amount comes from the API prices listed at claude.com/pricing#api, with discounts already subtracted. Fees of $7.00 after discount, for instance, are invoiced as 700 units. That one-cent unit, whose $0.01 USD price is fixed, is the Claude Consumption Unit (CCU).